**Q: Getting 429s when I rerun the telemetry destination test quickly. Why?**

The tests are probably too close together. The Claude API's beta Test a Telemetry Destination endpoint, which sends one test span to a registered OpenTelemetry destination, asks callers to wait 10 seconds between tests of one destination. A request that arrives sooner may be answered with status 429.

```
POST /v1/organizations/telemetry_destinations/{destination_id}/test
```

The interval applies to repeated tests of the same destination, so leave at least 10 seconds before calling this path again with the same `destination_id`.